No intermediate page follows a "no" on your permission screen: the browser goes to the `redirect_uri` from Claude's authorization request, carrying Claude's `state` and the error. A denial that comes back from `auth.claude.com` is handled in two steps instead, with your login page shown first and the error sent to Claude only if the person chooses to cancel there. In connector sign-up with Claude (beta), both endings use the parameter `error=access_denied`.